**TLS, bind address and proxies for the Claude apps gateway**

Whether a Claude apps gateway needs certificate paths depends on where TLS ends. If an ingress in front of the gateway terminates TLS, the configuration omits the `tls` block. If the gateway handles TLS itself, that block points to a `cert` file and a `key` file. The bind address (`host`, such as `0.0.0.0`), the `port` (such as `8080`), the `public_url` and the proxy source ranges in `trusted_proxies` sit beside it. All of these keys belong to the `listen` section of `gateway.yaml`.

```yaml
listen:
  host: 0.0.0.0
  port: 8080
  public_url: https://claude-gateway.internal.example.com
  tls:
    cert: /certs/gateway.crt
    key: /certs/gateway.key
```